A GIS analyst approves the sign-in page in his browser, switches back to his terminal, and sees his email address with a question. Moments after he answers, Claude Code restarts, and he worries that it crashed.

Nothing went wrong; this is the last step of signing in to Claude for Government, where Claude Code is in early access. If the terminal shows **Signed in to Cloud gateway as** followed by the user's email address, the user confirms with **Yes, continue**. The terminal then reads **Connected to Cloud gateway**. Claude Code downloads the organization's settings, which reach it only after a user has signed in, and restarts to apply them.

A **Managed settings require approval** prompt may appear if those settings include items that users must approve. Afterward, he can run `/status` inside Claude Code and check that **API provider** reads **Cloud gateway**.